An IT lead at a logistics company keeps a spreadsheet of the add-ons that employees use with Claude, updated by asking team leads every few weeks. The answers arrive late and rarely agree.

The Claude API can supply those numbers through Get Plugin Usage, an endpoint in the beta organization analytics API. It returns install and invocation usage for each plugin in the organization, sorted by plugin name and split into pages. Coverage spans Claude Code, Cowork, and Chat and Cowork unified, which is Cowork's features inside claude.ai chat. The request must use an API key with the `read:analytics` scope.

```
GET /v1/organizations/analytics/plugins?date=2026-04-14
```

That call returns plugin usage for one UTC day, which can replace the survey of team leads.